**Disable API Key and Enable API Key (Claude API)**

Disable API Key and Enable API Key are a pair of Claude API Organization endpoints. Disable API Key turns an API key off until it's enabled again. Enable API Key turns a disabled API key back on. Both use `POST` and identify the key by `api_key_id` in the path.

```
POST /v1/organizations/api_keys/{api_key_id}/disable
POST /v1/organizations/api_keys/{api_key_id}/enable
```